**Can PHI go into Claude Code or Cowork right after HIPAA is enabled?**

Protected health information (PHI) has to stay out of any product that the Business Associate Agreement (BAA) doesn't cover. For a Claude Enterprise organization that has enabled HIPAA but whose Primary Owner hasn't yet applied the HIPAA configuration for Claude Code and Cowork, that rules out Cowork, which works but is uncovered. It also rules out Claude Code, with one exception. The exception is zero data retention (ZDR): with ZDR enabled, which only qualified accounts can have, Claude Code is covered.